**How narrow can the board get?**

Imran is drawing mockups of a newsroom's story board and needs a width to design for. His first draft assumes a wide desktop canvas and adds a "return to chat" link of his own.

The board is an MCP App, an interactive interface that runs within Claude's conversation, and it will sit in the side panel, which holds an app beside the chat on web and desktop. By default, the panel opens at about half the width of the chat area. Users can resize it down to about 320px, so the mockups should cover that narrow case as well.

Navigation is already there: icon buttons at the top of the panel take users on to full screen or back to the conversation. The panel isn't available in every organization or conversation.